**Do I need a direct Anthropic integration just for citations?**

*I always thought citations were exclusive to Anthropic's own API. We buy Claude through a cloud provider, so I was about to set up a second, direct connection. Necessary?*

Not if your provider is one of the supported platforms. Citations, which have Claude return the exact passages from your documents that back its claims, aren't exclusive to the first-party Claude API. The Messages API also offers them on six other platforms: Microsoft Foundry, Claude Platform on AWS, Amazon Bedrock, Amazon Bedrock (bedrock-runtime), Claude Models on Google Cloud (Anthropic managed), and Claude Models on Google Cloud (Google managed). All models are supported on each one. If you already call the Messages API through any of these, citations are available to you there.